**Where do `cache_control` breakpoints go in a computer use agent loop?**

*I know prompt caching allows four. What's the best split?*

Use one fixed breakpoint and up to three moving ones. The fixed one goes after the system prompt and tool definitions. The others go on the most recent turns, one per turn, each on that turn's last `tool_result` block. Move them forward on every turn of the loop.

Watch out for batch actions, where Claude issues several computer tool calls in a single turn. Marking several results within one batch gains nothing, because those breakpoints behave as a single one. Each still uses up a slot in the Claude API's limit of four, so mark only the final `tool_result` of the turn.